**Permanently removing a memory store and its contents**

A developer who wants a Claude API memory store gone, together with all of its memories and all of its memory versions, needs only one request. That request is final, because no undo exists for it. The call uses the HTTP method `DELETE` on the path `/v1/memory_stores/{memory_store_id}`, and it is the beta endpoint called Delete a Memory Store.